Exponential backoff from 0.5 to 8 seconds is the wait a Claude SDK uses before a retry when the failed response has no `retry-after` header. A parallel default covers whether to retry at all. Absent an `x-should-retry` header, the SDK tries again after connection errors, timeouts, statuses 408, 409, and 429, and any status of 500 and above. The Go SDK is narrower for some create methods, which it retries in fewer cases.